**`tools.N.custom.input_schema: JSON schema is invalid` in Claude Code**

```text
API Error: 400 ... tools.N.custom.input_schema: JSON schema is invalid
```

This Claude Code error reports that one tool in the request declared an `input_schema` that isn't valid JSON Schema draft 2020-12. The Claude API refuses the entire request because of that one tool. `N` is a number giving the failing tool's position in the request's list of tools. It is an index, and it can't be looked up as a tool name.